`multiagent` and `metadata` are both optional, top-level fields of type object on a Claude Managed Agents agent, and they do unrelated jobs. `multiagent` configures subagents, dynamic workflows and the advisor. `metadata` stores arbitrary key-value pairs of the developer's choosing. An agent body that uses `metadata`:

```json
{
  "name": "Docs reviewer",
  "model": "claude-opus-5-6",
  "metadata": {"team": "docs"}
}
```

The key `team` is only an example, as the pairs are arbitrary.